**Worked example: finding the cause of a slow agent with Datadog Agent Observability**

Suppose a team runs an agent built on the Claude Agent SDK and already keeps its telemetry in Datadog. The scenario is hypothetical, and the capabilities are the ones Datadog describes in its Claude Marketplace listing.

1. **The data is captured.** Datadog's out-of-the-box Claude Agent SDK integration automatically records traces (step-by-step records of the agent's work) and performance telemetry. Datadog provides an Anthropic integration of the same kind, and it says both make Claude-powered agents easier to monitor and optimize.

2. **A signal moves.** In production, Datadog Agent Observability watches output quality, latency, token usage and errors, which lets teams catch regressions, detect drift and control costs. In this example, latency, the time a response takes, has risen.

3. **The team reads the trace.** Because every workflow step is traced, the engineers can look for the step that slowed down. Here it is a tool call.

4. **The team widens the view.** The product correlates agent telemetry with APM (application performance monitoring), logs, infrastructure and RUM (real user monitoring). Datadog calls this full-stack context, and it serves to pinpoint issues across prompts, models, tool calls and downstream dependencies. In this case the engineers follow the slow tool call to a dependency behind it.

All four steps take place in the team's own Datadog environment. The listing states that everything runs there, where the customer's metrics, traces, logs and other telemetry already live.